**Questions from a product team that sends user profile IDs**

A software company plans to link cloud accounts in Anthropic's Verification Portal so that it can send user profile IDs. Its engineers raised these questions.

*Our developers use Claude for coding help. Which use is that?*

It's **Internal use**, one of two answers to a question that the portal can ask about an AWS account or a Google Cloud project. **Internal use** covers assistants, coding help, and data analysis for you or your team.

*Claude writes summaries that our subscribers read, but they have no prompt box. Is that internal?*

No. A product or service that people outside your business use is **Customer use**, whether or not those people can prompt the model and whether or not they pay. A company with both uses keeps them in separate accounts.

*Which organization do we link from?*

For sending user profile IDs, link from the Anthropic organization that creates your user profiles. One case is handled differently: if your customers use Claude through your product on Claude in Microsoft Foundry, don't link the Azure subscription yourself, because your account team links your Foundry organization instead.

*Is anything left once the link succeeds?*

One message is. Let your Anthropic account team know which accounts or projects you linked.

*We linked from the wrong organization. Can an admin fix it?*

Not alone. Moving a linked account to another organization, like unlinking it, goes through your account team or Anthropic support. Revoking the verification access that you granted in your cloud won't help, since the link survives a revocation.